Clicking through settings to let Claude see another codebase from Slack has become a weekly chore at a pet-sitting marketplace. A developer wants to do it from code.

The Bundle repositories endpoints of the Claude Tag API get and update the repositories of a Claude Tag Bundle, which gives Claude GitHub access wherever it is attached in Slack. The API is in beta (header `experimental-claude-tag-2026-10-21`) and available to Claude Enterprise organizations only. It needs an Enterprise Admin API key in `ANTHROPIC_API_KEY` with `read:claude_tag` and `write:claude_tag`. In Python:

```python
client = anthropic.Anthropic()
bundle_id = "capp_011CZkZjLP1cWxj5EtMmdgbq"

result = client.beta.organization.claude_tag.bundles.repositories.retrieve(bundle_id)

client.beta.organization.claude_tag.bundles.repositories.update(
    bundle_id,
    repositories=[*result.repositories, "acme/web"],
)
```

An update replaces each list that is sent, removing anything left out, and keeps the other list. A new repository must be in a connected GitHub organization where Claude's GitHub App reaches it.